A fitness-app team ends a pilot, detaches its Google Cloud Storage bucket from every workspace, and tries to remove Anthropic's record of the bucket. The request fails, so the developer schedules a nightly retry, expecting it to clear eventually.

The record is an External Storage, used for customer-owned storage in Enterprise Frontier Safeguards (in beta). The Admin API deletes one only if no workspace has ever used it. After a workspace has used the bucket, this Python SDK call fails with `error.details.error_code` set to `external_storage_in_use`:

```python
client = anthropic.Anthropic()

deleted = client.beta.organization.external_storage.delete(
    "estrg_01SDCCSbTxrXDpWc1phhtcfK"
)
```

Detaching doesn't restore eligibility. The status stays `active` or `draining` even after the last detach, whereas deletion needs `pending_configuration` or `available`. Drop the retry job and contact your Anthropic account team.